While building a help bot that answers coworkers' questions about developer tools, an engineer finds two notes on Claude trace export that look contradictory. One says that HIPAA is not covered, and the other says that HIPAA organizations can still export something. She needs a single correct answer for the bot.

Both notes hold. OpenTelemetry API tracing on Claude Platform, which sends spans of Messages API requests and Managed Agents sessions to a configured destination, has the HIPAA status "Not eligible". Alongside that status, a HIPAA organization is able to export metadata. The bot's answer should keep both parts and add a related symptom: spans without prompts or responses, despite a destination set to **Full content**, can mean the organization has a HIPAA or FERPA data-handling restriction with Anthropic. HIPAA status is listed apart from zero data retention, for which tracing is eligible, with restrictions for Covered Models.